**Q: I'm building a forecast tool in Python with the Claude Agent SDK. Coordinates are mandatory, but the number of hours should be optional and limited to 1 through 24. What would that schema look like?**

Pass a full JSON Schema dict to the `@tool` decorator as the input schema, since the simple name-to-type dict requires every key. Use `minimum` and `maximum` for the range. Only `latitude` and `longitude` appear in `required`, and leaving `hours` out of that list is what lets Claude omit it.

```python
{
    "type": "object",
    "properties": {
        "latitude": {"type": "number"},
        "longitude": {"type": "number"},
        "hours": {
            "type": "integer",
            "minimum": 1,
            "maximum": 24,
            "description": "How many hours of forecast to return",
        },
    },
    "required": ["latitude", "longitude"],
}
```

Inside the handler, `hours = args.get("hours", 12)` supplies a default when the value is absent.